A team lead at a logistics company asks an internal planning assistant, built on Claude Opus 5.6, to plan the move to a new warehouse scanning system. The plan lists sensible steps but has no dates and no waiting period for the rollout. When asked about a single task, the assistant gives a duration that doesn't match how long the staff would take.

Both symptoms match how Claude Opus 5.6 handles time. For a task it is given, its estimate usually assumes that the model does the work itself. Its plans might also omit timelines and waiting periods, such as for a rollout.

The fix belongs in the request: ask for a timeline and name who will do the work.

```text
Include a timeline. Two warehouse engineers will do this work.
```